Three causes of broken reasoning call for three separate diffs, not one combined patch. When a Claude API integration on Claude Haiku 5.5 or another preserved-thinking model loses `thinking` blocks to history edits, each cause is fixed separately and numbered by the order of application. Beside each diff go the before-and-after break share (the share of conversations that break) and one status: "applied and measured", "proposed" or "needs an eval". A preserved-thinking migration report collects this numbered list under "Changes".